A property-management company gives its agent a credential scoped to viewing leases. Once a week, the maintenance tool answers with an `insufficient_scope` error because it needs to create work orders, and a developer proposes letting the token grow on demand.

Self-hosted Claude Managed Agents has a field for that: `allowed_step_up_scopes`, inside an entry of the file-only setting `agent_identity.wag.authorization_servers`, which lists the OAuth authorization servers that issue agents' access tokens. The field lists values beyond the credential's scope that an MCP server may request through an `insufficient_scope` error. It has no default, so nothing is listed until someone adds a value.

The reach is wider than the one tool. Provided the authorization server allows it, every MCP server under that entry can add the listed values to the token of any agent, and no person approves the step. The lease-viewing tool, if it sits under the same entry, gains that ability as well.